**Q: Our designers want a fully branded meeting screen, but I'd rather get Zoom's stock interface working in React Native first and customize later. Does the Zoom plugin's guidance back me up?**

It does. The Meeting SDK React Native preflight runbook in the partner-built Zoom plugin for Claude recommends choosing the default, full UI first. A custom UI comes afterward, once joining and starting meetings is stable. The condition is specifically a stable join/start flow, so the branded screen your designers want should wait until your app can reliably join or start a meeting through the default interface. This advice appears in the runbook's first step, where you confirm the integration surface.